# Design Note: Layers That Decide Whether a Claude Code Session Connects to Remote Control

Remote Control lets a local or SSH Claude Code session appear on other devices signed in to the same claude.ai account. Several controls can keep sessions from connecting, and each has a different reach.

**The saved Desktop choice.** A person using Claude Desktop can pick **Off** or **Only start new sessions** in the **Use Remote Control from your phone and other devices** dropdown, turn off the **Connect new sessions to Remote Control** switch, or answer **Keep off** when Desktop asks. New Desktop sessions on that computer then don't connect automatically, even if `remoteControlAtStartup` says to.

**The startup key.** A control that was never changed stores nothing, even when it displays **Off** or **Only start new sessions**. In that state, setting `remoteControlAtStartup` to `false` in `~/.claude/settings.json` keeps new sessions from connecting, and it ends automatic connection for terminal sessions as well. If managed settings set the key to `true`, use the next layer.

**The computer-wide stop.** `disableRemoteControl` set to `true` in `~/.claude/settings.json` covers any session on the computer, CLI sessions included. Sessions connected before the file was saved can remain connected until Remote Control is turned off for them.

**The managed layer.** With Claude Desktop v4.4212.0 or later, an administrator can set `remoteControlAtStartup` to `false` in a computer's highest-ranked MDM policy or managed settings file. Desktop sessions there don't connect automatically, even when server-managed settings hold `true`. A user-level `HKCU` registry value shouldn't be used for this. The key governs automatic connection only, so people can still turn Remote Control on for a session. Preventing that is done in the admin console.